A freelance developer found an unfamiliar project online and wants Claude Code to work through it overnight with permission prompts switched off. He assumes that a sandboxed Docker environment makes this harmless.

That assumption is wrong. A dev container, the isolated environment in which Claude Code's commands run apart from the host machine, offers substantial protection, yet no system is fully immune to attack. When Claude Code is started with `--dangerously-skip-permissions`, the dev container does not prevent a malicious project from exfiltrating whatever can be reached inside it. That includes the Claude Code credentials kept in `~/.claude`.

Two rules follow for him. He should use a dev container with Claude Code only on repositories he trusts, which rules out this stranger's project, and he should monitor Claude's activities instead of leaving the session unwatched.